Reusing a thinking block in another account worked, for one model launched on September 28, 2026, only when the second account was linked to the account that had produced the block. The same blocks were also bound to their model and their conversation. Older models' blocks were left out of the account rule, which applied to thinking blocks from Claude Sonnet 5.5.